**"Chat and Cowork unified" in dashboard charts**

"Chat and Cowork unified" is a selectable option in two charts of the analytics dashboard for Claude Team organizations: Active members and Spend by model. It represents usage of the new unified Claude experience, which combines chat and Cowork. The Total spend chart also displays it, as a line of its own. Spend charts appear only if the organization has usage credits turned on.